**PDF input, citations, thinking and other core Claude features**

PDF input, citations, search results content blocks, adaptive thinking and effort, extended thinking and 1M context windows are generally available (GA) on all five Claude platforms: the first-party Claude API, Claude Platform on AWS, Amazon Bedrock, Google Cloud Vertex AI and Microsoft Foundry. The same holds for Messages, streaming, tool use and the client-implemented bash, text editor and memory tools. Token counting is GA on all five as well, with one gap: for Claude Fable 5.2 and Claude Mythos 5.2 on Bedrock it is unconfirmed, meaning not verified either way.